**Is there a way to look for a flat to rent or buy from inside Claude?**

Yes. The Claude marketplace has a listing for idealista, at claude.com/marketplace/plugins/idealista, which connects the idealista property service with Claude. Its stated purpose is short: "Find properties to buy or rent". The listing therefore covers both kinds of search, purchases as well as rentals. To set it up, you open the listing and use its "Add to Claude" link, which opens in a new tab. Once idealista is connected, you describe the property that you want in conversation with Claude.